**I'm pretty new to this and don't have a data warehouse, just some spreadsheets. I assume the Data plugin for Claude is useless to me until I hook up a database?**

That assumption is mistaken. A warehouse connection is optional for the Data plugin in the Claude plugin marketplace. Without one, there are two ways to give Claude something to analyze: upload CSV or Excel files, or paste in results from a SQL query that you ran elsewhere. Your spreadsheets fit the first route if they are in Excel or CSV format. Connecting a warehouse such as Snowflake, Databricks or BigQuery adds direct querying and schema exploration, but file uploads and pasted results are enough for analysis.